**What powers the Kotlin LSP plugin**

The Kotlin LSP plugin for Claude Code runs on JetBrains' official Kotlin Language Server. According to its marketplace listing, the plugin also leverages technology from IntelliJ IDEA. The Kotlin language intelligence that it brings to Claude Code, including code completion, on-the-fly diagnostics and rename refactoring, is powered by that JetBrains server.